**How do I log three and a half hours on a Jira Cloud ticket through the API?**

Send `POST /rest/api/3/issue/{keyOrId}/worklog`, where `{keyOrId}` is the issue key or its numeric ID. The Jira API reference in the jira-api skill of Anthropic's claude-tag-plugins repository describes a body with three fields. `timeSpent` is a string such as "3h 30m", and `timeSpentSeconds` can be sent in its place. `started` is a timestamp. `comment` is written in Atlassian Document Format (ADF), a JSON tree used for Jira's rich text.

```json
{
  "timeSpent": "3h 30m",
  "started": "2025-06-01T10:00:00.000+0000",
  "comment": {"type": "doc", "version": 1, "content": [
    {"type": "paragraph", "content": [{"type": "text", "text": "Plain text"}]}
  ]}
}
```

A `GET` on the same path lists the issue's worklogs.